**One link opens, the other asks for a login**

A bakery owner sent her accountant two links from Claude: a new written report and a spreadsheet of costs. He has no Claude account. The report opened, though without its chart, and the spreadsheet wouldn't open at all.

Claude docs and sheets follow their own rules under "Anyone with the link." Most docs created after 4 PM PT on December 14, 2026 open without sign-in. Older docs, and all sheets, open only for people signed in to Claude. A visitor who isn't signed in won't see comments, charts, diagrams, or some other parts, which explains the missing chart.

The accountant needs to sign in to Claude to open the sheet. Even then, the link lets him only view a doc or sheet. For edit access, the owner would invite him by email as an Editor (beta on Pro, Max, Ultra, Team, and Enterprise plans).